Data retention for programmatic tool calling follows from how the feature is built. This Claude Platform feature, which has Claude call your tools from code, runs on the code execution infrastructure and uses the same sandbox containers as the code execution tool. Container data, including execution artifacts and outputs, is retained for up to 30 days. For that reason the feature is not eligible for zero data retention (ZDR).